One core idea per body section, backed by evidence, examples or data, is the rule for the middle of a blog post, with a descriptive H2 heading above each section and H3 headings for any subsections. Before that, the introduction catches attention through a question, statistic, bold claim or relatable scenario, previews the post's coverage and works in the primary keyword. Both guidelines belong to the blog template of `content-creation`, the writing skill in Anthropic's marketing plugin.